**After I delete a group's Claude Code managed settings through the API, I still have to take it out of the group order myself, don't I?**

No, the delete call covers that. The Claude API's beta endpoint Delete RBAC Group Claude Code Managed Settings does two things: it deletes the RBAC Group's Claude Code managed settings, and it removes the group from `rbac_group_order`, the organization's RBAC Group order.

```
DELETE /v1/organizations/claude_code/managed_settings/rbac_groups/{rbac_group_id}
```

Membership in that order matters because, in `rbac_groups` mode, members who belong to no RBAC Group in `rbac_group_order` receive the default Claude Code managed settings. You can view the order with `GET /v1/organizations/claude_code/managed_settings/configuration`.